**A teammate mentioned the "Ship Code Faster with Claude Code on Vertex AI" event and said Anthropic staff were answering questions during it. So I assume the presenters were up there live the whole time?**

No, the presentation itself was pre-recorded. Anthropic offered "Ship Code Faster with Claude Code on Vertex AI" as a rebroadcast of its April 2 session. Your teammate is right about the questions, though: the event listing said Anthropic team members would be in the chat live to answer them. The live element was that chat, while the talk came from the earlier session. The webinar, which covers Claude Code's capabilities and its setup on Google Cloud's Vertex AI, is listed on claude.com as on demand.